The crossword-clue generator at a puzzle magazine ran for weeks with no project named in its Python code or its environment. Moved to a new machine with a different kind of Google credential, it no longer picks one up, and its developer wants to know where the old value came from.

On Claude Models on Google Cloud (Anthropic managed), the beta SDK clients, such as Python's `AnthropicGoogleCloud`, look for the project ID in a fixed order:

1. A value passed to the constructor (`project` in Python).
2. `ANTHROPIC_GOOGLE_CLOUD_PROJECT`.
3. `GOOGLE_CLOUD_PROJECT`.
4. The project reported by Application Default Credentials, the mechanism from which the clients get their Google access token.

The generator had been relying on the fourth step, which supplies a project only when the credential type carries one. Setting `ANTHROPIC_GOOGLE_CLOUD_PROJECT`, or passing `project`, removes the dependence on the credential type.